`expires_in` in the OAuth token endpoint's reply and the `exp` claim in the token affect whether a self-hosted Claude Managed Agents server stores a token. This applies to the `oauth_exchange` credential supplier, which gets short-lived tokens for a model gateway. When the reply has no `expires_in` and the token also has no `exp` claim, the server still sends the token but doesn't store it. As a result, it asks for another token on every model call.